`shell: bash` in the frontmatter of a Claude Code skill declares that the skill requires bash.

```yaml
shell: bash
```

If Git Bash can't be found, Claude Code reports ``Skill <name> requires bash (`shell: bash` in frontmatter) but Git Bash was not found``, with `<name>` replaced by the name of the skill that carries the setting.